**The `ChatBot` class in `chatbot.py`**

`ChatBot` is the Python class that encapsulates Anthropic SDK interactions in Anthropic's example customer support chatbot for Claude. It has two main methods: `generate_message` calls the API, and `process_user_input` handles each incoming user input. The module runs `load_dotenv()` first, and the constructor then creates an `Anthropic()` client. Conversation history is kept in `session_state.messages`.

```python
from anthropic import Anthropic
from dotenv import load_dotenv

load_dotenv()


class ChatBot:
    def __init__(self, session_state):
        self.anthropic = Anthropic()
        self.session_state = session_state
```